Months ago, Lucía linked Claude to a couple of outside services for her grant-writing work. Today she can't remember which ones, and she wants to check the list before adding another.

The place to look is the Connectors area of Claude's settings. Links between Claude and remote MCP (Model Context Protocol) servers, which are internet-hosted sources of tools and data, are called Custom Connectors. Lucía opens either Claude Desktop or Claude in her browser, goes to the Settings page and clicks "Connectors" in the sidebar. That view shows the connectors she currently has configured and provides options for adding new ones. The sidebar entry is the same starting point whether she uses the desktop app or the browser.